A résumé clearly lists a city, but the JSON returned by the Claude API has no `city` key. In structured outputs, where a JSON schema constrains the response, this can happen on models such as `claude-sonnet-5-6` because the schema treats `city` as optional, and Claude might pass over such a property despite available data. Mark `city` as required instead, and permit `null` if some résumés give no location.